An advisor preparing for a client review can get a document that begins its numbered body with (1) Client Snapshot, (2) Relationship Signals and (3) Since We Last Met, continues through (4) Portfolio Review, (5) Planning Opportunities and (6) Proposed Agenda, and ends with (7) Talking Points & Anticipated Questions and (8) Action Items (draft — confirm in meeting). These eight sections, in this order, are the layout produced by `/pre-meeting`, a skill in the Claude for Financial Advisors plugin from Anthropic.